The comparison step of `nav-tieout`, a skill in the statement-auditor plugin of Anthropic's anthropics/financial-services repository, checks each line on a limited partner (LP) statement against the value Claude recomputed from the fund's net asset value (NAV) pack. The tolerance is `0.01`. For every mismatch, Claude is told to note which input drives it. The skill offers this sample note: "allocated P&L differs — statement used 12.40% ownership, NAV pack shows 12.38% after the Q1 transfer".